Estimating deployment costs and finding industrial IoT applications are among the things a Claude user can do once a particular industrial connector is added. Setting up alarms and automated data transformations belongs to the same set of capabilities, as does working with connected machines by way of application-specific tools. All of these come from IronFlock, listed in the Claude marketplace.